**Q: I just inherited a set of accounts and need to get up to speed on each one. Does the Endgame plugin for Claude have anything that gives me a rundown of a single account?**

Yes. The skill for that is `account-brief`, one of seven in the Endgame plugin for Claude. Its listing says it produces a source-backed account brief for GTM (go-to-market) work. The skill is meant to be used when someone asks for an account overview, an account brief, account research, account prep or an account strategy snapshot. Asking for an overview of one of your newly inherited accounts fits that description, as does asking for research on it or a snapshot of the account strategy.